**Q: How should the agent phrase its final verdict under the cwc-workshops triage runbook, and what happens if no commit is to blame?**

The `incident-triage-runbook` skill in Anthropic's "Ship Your First Managed Agent" workshop asks for a single line at the bottom of the agent's reply, in this form:

```markdown
**Root cause:** `<sha>` — one sentence on the mechanism.
```

Here `<sha>` stands for the SHA of the commit behind the offending deploy, and the sentence explains how the failure came about. When the cause wasn't a deploy, the agent puts the component or upstream dependency in that slot instead, with `db-primary` and `stripe-api` given as examples. The length limit does not change in that case: the explanation is still one sentence.